Confirming that a Zoom Team Chat chatbot receives its webhooks comes down to four observations. Saving the Bot Endpoint URL should lead to Zoom validating it successfully. Adding the bot should produce a `bot_installed` event. Typing a slash command should produce `bot_notification`, and clicking a button in a chatbot message should produce `interactive_message_actions`. These checks are the success indicators given under "Verify Webhook is Working" in the Zoom plugin's Team Chat webhook guide, part of the anthropics/knowledge-work-plugins repository.